A pest control owner runs several campaigns and wants a simple label on each: leave it alone, keep an eye on it, or worry.

The diagnostics reference of the ad-manager skill in Anthropic's Small Business plugin defines such statuses, measured against the account's own trailing 90-day average:

| Status | Rule |
|---|---|
| Working | Cost per result within 15% of the trailing average or better, volume steady or rising |
| Watch | Cost per result 15-40% worse, or frequency above 3, or volume falling two weeks running |
| Problem | Cost per result more than 40% worse, or spending with zero results for 14+ days |

Frequency is the number of times the average person saw the ad. Suppose her average is USD 50 per lead. A campaign at USD 55 with steady volume and frequency 2 is Working, USD 65 is Watch, and USD 75 is Problem.